A program officer at a nonprofit software foundation is preparing a briefing on what AI companies have actually contributed to the security of freely available code, and she wants concrete items for Anthropic's entry.

Anthropic listed its contributions through Project Glasswing in an announcement on August 21, 2026. Project Glasswing is the effort that gave a small group of organizations securing critical software access to Claude Mythos Preview and its successor, Claude Mythos 5.

By Anthropic's account, the open-source work had four parts. It made $4M in direct donations to open-source security organizations. It provided credits to the open-source security foundations in the program. It helped scan and patch widely used projects. It also supported coordinated vulnerability-fixing efforts like Akrites and Gold Eagle. In her briefing, the $4M figure belongs to the direct donations, with the credits listed as a separate item.